**Porting our file-listing code from Python to Java and PHP. What is `scope_id` called there, and what value goes in it for Claude Managed Agents?**

Java spells it `scopeId`, PHP uses `scopeID`, and C# and Go both use `ScopeID`. It is a filter on the Files API endpoint `GET /v1/files`, and its value is a Claude Managed Agents session ID, such as `sesn_abc123`. The result is the set of files associated with that session, each exposing an `id` and a `filename`.

Carry the header over when you port: filtering this way requires the `managed-agents-2026-04-01` beta header, passed explicitly. The list method is `client.beta().files().list()` in Java, `$client->beta->files->list()` in PHP, and `client.Beta.Files.List()` in Go and C#.